**Department totals that exceed the company total**

Bashir, a university IT director, wants Claude activity per department without adding up individual rows himself. His first grouped report sums to more than the institution's overall figure.

The Claude API's List User Activity endpoint (Claude Enterprise plan, `read:analytics` scope) aggregates its per-member rows per RBAC group:

```
GET /v1/organizations/analytics/users?group_by[]=rbac_group_id
```

`rbac_group_id` is the only supported dimension here, and any other returns 400. Grouped rows carry the group value as an additional field and paginate through `next_page`, like ungrouped responses.

The overshoot is normal. A user is attributed to every group they held at any point during each covered UTC day, so a professor in two groups counts in both. Grouped rows are not an exclusive partition and can sum above org-level totals.